Three days are budgeted in a sprint plan at a board-game café chain for "new test fixtures and table columns". The team is moving its Claude event importer from fetching fixed time ranges to resuming where the last run stopped, and assumes that the records will look different afterwards.

They will look the same. In the Compliance API Activity Feed, the old approach is window polling (bounded by `created_at.gte` and `created_at.lt`) and the new one is cursor-driven incremental reads. Both return identical `Activity` objects, so the existing columns and sample records stay valid.

The difference lies in the state that the client persists between calls. The cursor-driven importer takes a cursor from one response, stores it durably, and passes it on the next request. The sprint time belongs on that storage and the logic around it.